Supersei CRM, the connector between Claude and the Supersei sales CRM, gives marketing users a staged way to run a campaign. They can preview an audience and prepare a campaign, on WhatsApp or by email, as a draft. Launching is conditional: the campaign goes out only after the user has confirmed the exact count.